**Q: I believed `claude plugin eval` only fails when a score is under the threshold. All my cases meet `--threshold`, yet it exits 1, and I'm using `--json` so I figured there'd be no explanation printed. Where do I look?**

Look at stderr. When every case scored at or above `--threshold` and the Claude Code command still exits 1, a line on stderr names the cause, and that line appears even under `--json`.

Low scores are only one way to fail. A case file may have failed to load, for example, or some runs may have ended on an API error such as a rate limit or a plan usage limit. Runs in the no-plugin baseline count toward that API-error warning too, so every case can pass while the command fails.